An operations director is drafting a proposal to automate photo labeling, and her finance partner asks two things: how much time has anyone actually saved, and did the descriptions get worse?

Anthropic's case study on Wedia Group gives one company's result on both points. Wedia provides digital asset management (DAM) solutions and integrated Claude into its platform to analyze and describe uploaded images. According to the case study, metadata generation time, also called tagging time, was reduced by 90%. The case study also reports that the accuracy and detail of image descriptions significantly increased, though it attaches no number to that gain.

In her proposal, the director cites the 90% figure as Wedia's reported outcome and describes the quality improvement in words only.